# Three Events Across a Version Change: A Timeline

Follow one organization's Access Transparency transparency log (beta), the append-only record that Anthropic exposes through the Compliance API. Each event becomes a leaf entry: one schema-version byte, then canonical JSON.

**Earlier: the log writes `0x01`.** Event A is appended. Its JSON has the 11 required keys, and this version defines no optional field.

**The log starts writing `0x02`.** The field set gains one optional member, `user_profile_id`, identifying the user profile under which the accessed or preserved data was created. Event A is untouched. Leaves keep their bytes, hash, and version permanently, which is why added fields, added event types, and revised rules ship under a new version byte.

**Event B arrives with `user_profile_id`.** Its JSON has 12 keys, the extra one sorted after `type` and before `workspace_id`.

**Event C arrives without it.** The log does not fall back to `0x01`. It keeps using the current version for all new leaves until it begins the next one, so C has 11 keys under version `0x02`.

| Event | First byte of entry | Top-level keys |
| --- | --- | --- |
| A | `0x01` | 11 |
| B | `0x02` | 12 |
| C | `0x02` | 11 |

**One tree holds all three.** The hashing is RFC 6962's for every version. Each leaf is `SHA-256(0x00 || entry)`, so the input for C begins `0x00 0x02`: the prefix first, then the version byte that opens the entry. If A and B are siblings, their parent is `SHA-256(0x01 || left || right)` over their two hashes, with no regard to their differing versions.